Two documents reach a contracts manager on the same morning: procurement forwards a vendor's draft SaaS agreement, and a sales rep needs a confidentiality agreement signed quickly. He wants to know whether these need different tools. In the `commercial-legal` plugin of Anthropic's claude-for-legal repository, one command covers both:

```
/commercial-legal:review
```

For a vendor MSA (master services agreement), the command reviews the draft against the team's playbook, meaning its recorded contract positions. It flags deviations, proposes redlines and routes the matter to the right approver. For an inbound NDA (non-disclosure agreement), it triages the document to GREEN, YELLOW or RED, so that lawyer time goes only to the NDAs that need it. The plugin treats every output as a draft for attorney review, not a legal conclusion.